The acceptance vote on a SEP, a proposal for the Model Context Protocol (MCP), follows the presentation at a formal review meeting of the Core Maintainers. The presenter is the author, the working group lead, or the sponsoring Core Maintainer, and the presentation covers the proposal, the remaining questions, and any implementation feedback. Once it is over, the sponsor opens the vote, which stays open for 7 calendar days.